Customers of a competitor-price tracker pay per report, and one of them disputes a charge that is higher than usual. The logs show why: Claude ran server tools, refused partway, and the app silently resent the request to another model after throwing away an unusable token.

That token belongs to fallback credit, a beta on the Claude API (header `fallback-credit-2026-07-01`) that credits what the first model read from its cache. It can't be redeemed when server tools ran and the request also set an output format or forced a tool, so discarding it was correct. The hidden resend was the problem. Without the token, a retry runs the server tools a second time and they are billed again. The tracker should surface either that cost or the error to its caller instead of retrying out of sight.